**I figured deleting an environment would be admin-only. Is it, on Claude Models on Google Cloud (Anthropic managed)?**

It isn't. `environments.delete`, which authorizes `DELETE /v1/environments/{environment_id}`, is in `roles/claude.user` as well as `roles/claude.admin`. The same pair of Google Cloud IAM roles holds these environment-management permissions too:

- `environments.create`: `POST /v1/environments`
- `environments.update`: `POST /v1/environments/{environment_id}`
- `environments.archive`: `POST /v1/environments/{environment_id}/archive`

The dividing line falls between those two roles and `roles/claude.viewer`. A Viewer has just the read-only permissions, `environments.get` and `environments.list` (`GET /v1/environments`), which User and Admin have too. What Admin adds over User is the set of permissions checked on your Anthropic organization, so anyone you make a Claude User can delete environments.